**The MCP servers in the Cloudinary plugin**

The Cloudinary plugin for Claude connects five MCP (Model Context Protocol) servers. They cover asset management, environment configuration, structured metadata, AI-powered image and video analysis, and automated media workflows. The last of these areas goes by the name Mediaflows. Together, the five servers are how the plugin brings Cloudinary's media management platform into a conversation with Claude.